**We changed just three plugins on a Claude Tag Bundle, yet `plugin_ids_incomplete` is `true`. I thought that only meant too many plugins?**

Hitting the 100-plugin cut is one cause among several. On the Activity Feed event `ccr_agent_proxy_profile_updated`, the flag is `true` whenever `plugin_ids_added` and `plugin_ids_removed` might omit some plugins. Cases include:

* A list was cut off at 100 plugins.
* Something removed from the Bundle wasn't a valid plugin ID.
* The organization uses a customer-managed encryption key, or couldn't be checked for one. Here both lists can come back empty.

With only three changes, the second and third cases are the ones to check. The Claude Tag API is a beta restricted to Claude Enterprise organizations.